**Worked example: placing one insurance ticket among 10 categories**

The Claude Cookbook guide "Classification with Claude" by Garvan Doyle (published May 19, 2024) builds a Python classifier for insurance support tickets, with the model set to `claude-haiku-5-5`. One of its labeled training tickets shows how the category definitions work:

> I just got my auto policy renewal bill and the cost seems to be more than what I usually pay. Could you explain the reason for the increase?

**The candidates.** A ticket receives one of these labels: Billing Inquiries, Policy Administration, Claims Assistance, Coverage Explanations, Quotes and Proposals, Account Management, Billing Disputes, Claims Disputes, Policy Comparisons, or General Inquiries.

**The definitions.** Every category is described by a brief list of what it covers, and three lists look relevant to this ticket. Policy Administration includes questions about policy renewals and reinstatements. Billing Disputes includes complaints about unexpected or incorrect charges, along with refund requests. Billing Inquiries includes questions about invoices, charges, fees and premiums. General Inquiries is the fallback for tickets with no neat fit elsewhere.

**The label.** The dataset marks this ticket as Billing Inquiries. The customer asks for an explanation of a bill and requests no refund.

**The prompt for a new ticket.** When an unlabeled ticket arrives, the guide's prompt template combines that user query with the class definitions and with relevant examples fetched from a vector database of training embeddings. A labeled ticket such as the one above can be among those examples. Fetching them is retrieval-augmented generation (RAG), one of three techniques, with prompt engineering and chain-of-thought reasoning, that the guide layers progressively to move accuracy from 70% to 95%+.